At a logistics company, a technical lead has three things to hand to his team: a debugging setup, a connection to an internal shipment database, and several customizations that belong together. Each matches a use case that Anthropic lists for Claude Code plugins. Under sharing workflows, developers who build debugging setups, deployment pipelines, or testing harnesses can pass them to others. Under connecting tools, teams that link internal tools and data sources through MCP servers, which use the Model Context Protocol, can use plugins with the same security and configuration protocols to speed up the process. Under bundling customizations, framework authors or technical leads can package multiple customizations that work together for specific use cases. His teammates install plugins with the `/plugin` command.